Marisol is building a desktop assistant that speaks the Model Context Protocol (MCP), and she keeps a hand-edited spreadsheet of public servers that her users might want to connect. The list goes stale every week, and she has no reliable way to learn about new entries. What she needs is the official MCP Registry, an open catalog and API for publicly available MCP servers. The MCP Registry Working Group builds and maintains it so that three audiences can discover, evaluate, and install servers with confidence: clients such as Marisol's app, sub-registries that further distribute server metadata, and end users. Her assistant counts as a client, so it can draw its server listings from the registry's API at `registry.modelcontextprotocol.io` in place of her spreadsheet.